**Claude API's `bash` and `text_editor` tools come from Anthropic, so Anthropic runs the commands for me, correct?**

Your application runs them. These are Anthropic-schema client tools: Anthropic publishes the schema, while execution stays with you. They are the approach for standard dev operations such as bash, file editing, and desktop and browser control (`bash`, `text_editor`, `computer` and `browser`). The flow matches a tool you define yourself, with a `tool_use` block arriving, your code doing the work, and a `tool_result` going back. The reason to pick one over a custom equivalent is that its schema is trained-in, so Claude calls it reliably.